Step 3 of the anthropics/healthcare clinical-trial-protocol skill, which writes the intervention sections of a draft clinical trial protocol, has a quality checklist that Claude works through before finalizing. Three of its items concern the state of the protocol once the new text is written. Claude confirms that the content was appended successfully to the existing protocol draft. It also confirms that the protocol metadata, kept in `waypoints/02_protocol_metadata.json`, was updated correctly, and that the total protocol now contains Sections 1-7.